Novel-length translation jobs eventually outgrow the context window of a literary translation assistant. The developer wants early chapters condensed while Claude's reasoning about the most recent passages, such as its choices of register and character voice, remains usable.

On-demand compaction on Claude Platform (beta `compact-2026-09-04`) has an append-only form for this, in which thinking blocks in the turns kept after compaction stay valid. The request adds:

```json
"compaction": {"type": "summarize"}
```

Send the beta header on that request and on every later request carrying the returned `compaction` block.

The form exists on five platforms: the Claude API, Claude Platform on AWS, Google Cloud Vertex AI, Microsoft Foundry and Claude in Amazon Bedrock (`bedrock-mantle`). Supported models are not the same everywhere, so the translator's specific model and platform pair must be confirmed before relying on it.